How long does an agent's transcript stay around? On Claude Platform's beta agent product it remains until someone deletes it, because the resource it belongs to is stateful. The same product is not eligible for zero data retention (ZDR), unless it is self-hosted under Legacy ZDR. The stateful resource is the session, served at `/v1/sessions`, and the product is Claude Managed Agents.